**Example: the `book_team_meeting` prompt**

`book_team_meeting` is an example prompt, a saved message offered by an MCP server, written with the MCP Python SDK. It takes one argument, `day`, and returns a request to find and book a room for eight people on that date, trying 9:00, then 10:00, then 11:00.

```python
@mcp.prompt()
def book_team_meeting(day: str) -> str:
    """Book the team meeting. Give the day as a date like 2027-03-01."""
    return (
        f"Find an available room for eight people at 9:00 a.m. on {day}. "
        "If no room is available at 9:00, try 10:00, then 11:00. "
        "Book the first room you find, "
        "and tell me which room and time you booked."
    )
```